**Q: Krisp plugin for Claude: seven tools, including a meeting search. Correct?**

Correct on both counts. The Claude Marketplace listing for Krisp, a plugin that adds meeting context to Claude via transcripts and notes, shows seven tools, and `search_meetings` is one of them. The full set is:

- `date_time`
- `get_multiple_documents`
- `get_user_preferences`
- `list_action_items`
- `list_activities`
- `list_upcoming_meetings`
- `search_meetings`

Grouped by name, three of Krisp's tools begin with `list_` (action items, activities and upcoming meetings), two begin with `get_` (multiple documents and user preferences), one begins with `search_`, and `date_time` stands apart with none of those prefixes.